**Which plugin files are named freely and which are standard**

Three file names in a Claude Code plugin are standard and stay as they are: `plugin.json`, `hooks.json` and `.mcp.json`, all of them configuration. Scripts and documents are named by the author, in lowercase words joined with hyphens. A script's name should describe its job and carry a fitting extension (`generate-report.py`, `validate-input.sh`, `process-data.js`), while a document is a markdown file (`api-reference.md`, `migration-guide.md`). These conventions for supporting files come from the plugin-structure skill in Anthropic's plugin-dev plugin.